**Vaults and credentials in Claude Managed Agents**

Claude Managed Agents, a beta feature of the Claude API, uses two objects to handle secrets. A *vault* is a store of credentials that Anthropic manages on the developer's behalf. A *credential* is one individual secret kept inside a vault. The vault is the container, and each credential is an item within it.

The contents of a vault fall into two families. The first family is MCP credentials, which come in two kinds: OAuth credentials with auto-refresh, and static bearer tokens. The second family is the `environment_variable` credential, which is substituted into outbound requests at egress, that is, at the point where the request goes out.

| Family | Kind | Defining behavior |
| --- | --- | --- |
| MCP | OAuth | Refreshes automatically |
| MCP | Bearer token | Static |
| Non-MCP | `environment_variable` | Substituted into outbound requests at egress |

To put these secrets to use, a developer connects the vault to a session through the `vault_ids` parameter. Note what the parameter names: it refers to vaults, the containers, so a developer first stores a secret as a credential in a vault and then attaches that vault.

Because Managed Agents is in beta, raw HTTP calls to the vault endpoints must carry the header `anthropic-beta: managed-agents-2026-04-01`. The SDKs add it automatically for `client.beta.vaults.*` calls.